A moving company's quote assistant on Claude Haiku 5.5 collapses old furniture lists to save space. Nobody has time to change that this quarter, and the requests carry no special settings. One test request came back with a 400 error, so the developer plans to write just an error handler.

That covers half of it. Claude Haiku 5.5 has preserved thinking, and the Claude API's prefix check fails when `system`, `tools`, or an earlier message changed after a thinking block was produced. An integration that isn't append-only and leaves the beta setting `prefix_mismatch_behavior` unset has two behaviors to handle. It must catch the 400 error, and it must watch for failing thinking that reached Claude with no error at all.

It's possible to check which case a request gets, but the code should handle both regardless. Becoming append-only or setting `prefix_mismatch_behavior` would give one result on every request.